**I assumed the Limit on a seat tier in Claude for Government was a soft target and that I could go a few users over. Is that right?**

No. In Claude for Government, a tier's **Limit** is the number of seats your organization has been allocated for that tier, and you cannot assign more users to the tier than that number allows. When a tier with a Limit of 20 already has 20 users assigned, a twenty-first assignment isn't possible. The exception involves self-managed tiers, which you create and edit on the Tiers page: a self-managed tier has no Limit unless one is set for it. If one has been set, it caps assignments the same way. You can see each tier's Limit next to its **Assigned** count on the Seats page.